Nadia built an inventory lookup service for her family's furniture shop and hosts it at a public URL. It is her own creation, so it is not something she picked from a directory. She wants to ask Claude about stock from the shop floor on her phone as well as from her desk.

A self-built tool with a public URL connects to Claude as a remote connector, added as a custom connector. A remote connector is one that Claude reaches through the web, and it is available on all Claude surfaces: web, mobile, Cowork, Claude Desktop and Claude Code. After Nadia connects it, no extra setup is needed on each surface. The connector building docs cover how to build remote connectors.

Had her service run only on her own computer, it would be a desktop extension instead, limited to Claude Desktop and Claude Code.